# Glossary: pages, uploads, document blocks and middleware in Rust

The terms below come up when a program built on the Anthropic Rust SDK (in beta) does more than send a plain message to the Claude API.

**Page.** One batch of results from a list method such as `client.models().list(...)`. List methods return one page at a time.

**Auto pager.** The value produced by chaining `auto_pager()` onto a list call. It yields every item and fetches more pages as needed:

```rust
let mut models = client.models().list(ModelListParams::new()).auto_pager();
while let Some(model) = models.try_next().await? {
    println!("{}", model.id);
}
```

**Upload.** A file prepared for sending. It can come from disk through `Upload::from_path("report.pdf").await?.content_type("application/pdf")`, or from memory through `Upload::from_bytes("Crabs walk sideways.", "notes.txt").content_type("text/plain")`. Either form goes to `client.files().upload()`.

**File ID.** The `id` on the file that an upload call returns. A message uses the uploaded file through this ID.

**Document block.** The value that carries the file ID into a message, created with `DocumentBlockParam::from_file_id()`:

```rust
let file = client.files().upload(upload).await?;
let document = DocumentBlockParam::from_file_id(&file.id);
```

**Middleware.** Your own code, run around each request, for example to log it. `middleware::from_fn` builds it from an async closure that receives `request` and `next`, and the client builder's `middleware()` method registers it:

```rust
let log = middleware::from_fn(async |request, next| {
    let response = next.run(request).await?;
    println!("{}", response.status());
    Ok(response)
});
let client = ClientBuilder::from_env().middleware(log).build()?;
```

This example prints the status after `next.run(request)` completes and then returns the response.